Olu's library reports that every credential from Claude is properly signed by Anthropic, current and correctly addressed, so his order-lookup service lets them all in. A colleague asks what stops another company's agent.

The subject check does, and JWT and OIDC libraries don't perform it. One issuer serves every Claude Tag organization, so an identity token from Federated agent access can pass the signature, issuer, audience and expiry checks and still belong to someone else.

Olu has to write the check himself. The strongest form accepts only `sub` values that are full subjects of his own agents, and a gateway's list must also include the **Control subject**. The minimum form requires `sub` to start with his organization's **Subject prefix**, including the `/agent/`, or `tenant` to equal his organization ID. That minimum accepts every agent in the organization, including agents in channels created later.